**Does Anthropic do anything about malicious instructions on webpages when I use the browser use tool, or is it all on me?**

Anthropic provides two defenses against prompt injection, which is page content written to redirect Claude. The models that support the `browser_toolset_20260801` toolset, such as `claude-opus-5-5`, are trained to resist these injections. As an extra layer, classifiers automatically scan what the browser returns, such as page text or screenshots, when you use the tool.

When the classifiers flag a potential injection, they steer the model to check whether the instruction really came from you before acting on it. Your own precautions, such as isolating the browser and having a human confirm consequential actions, remain important alongside these defenses.